A social media coordinator at a travel company notices that the advice on her channel's tone carries a middle rating. She wonders whether it is usable and why it did not score higher.

In the confidence scoring methodology of Brand Voice, Tribe AI's plugin for Claude Cowork, Medium confidence marks a guideline section that is reasonable but could benefit from more data or team confirmation. A section lands there when it meets at least 2 of these criteria: it has 1-2 corroborating sources; it is inferred from patterns rather than explicit instruction; minor inconsistencies were resolved via recency or authority; it is actionable but required some interpretation; it may have one unresolved conflict.

Her case matches the methodology's own example: tone for social media inferred from email templates and one Slack thread, with no official social media guidelines in existence.